**Ending live transcription, Zoom Meeting SDK on Windows. Which call?**

`IClosedCaptionController::StopLiveTranscription()` stops it. The method takes no arguments and returns an `SDKError`, with `SDKERR_SUCCESS` meaning that it succeeded. The Windows captions example in the Zoom plugin, which lives in Anthropic's `knowledge-work-plugins` repository, wraps the call in a small function. That function first returns early if `g_captionController`, its pointer to the caption controller, is null, and it prints a confirmation message only when the result is `SDKERR_SUCCESS`.

```cpp
void stopLiveTranscription() {
    if (!g_captionController) return;

    SDKError err = g_captionController->StopLiveTranscription();
    if (err == SDKERR_SUCCESS) {
        std::cout << "Live transcription stopped" << std::endl;
    }
}
```